**Decision guide for owners: what can be done about signing in to other apps with Claude**

Owners on Claude Team and Enterprise plans can use this guide to match a goal to an action. The feature in question, signing in to other apps with Claude, is in beta and lets members enter another app with their Claude account.

**Goal: switch the feature off, or approve only certain apps.**
Neither option exists. Owners cannot turn it off, and they cannot limit the apps that members sign in to.

**Goal: review which apps members have signed in to.**
Owners are not shown a list of these apps.

**Goal: make single sign-on (SSO) mandatory in one of those apps.**
SSO means logging in through the organization's identity system. Go to that app's admin settings and require it there.

**Goal: keep outside apps from drawing on the Claude subscription.**
No action is needed. An app that a member signs in to with a Claude account has no ability to use the organization's Team or Enterprise plan or to bill it.

**Goal: have Enterprise members register for an app as they connect it to Claude.**
Plan a rollout that doesn't rely on this. On Enterprise plans, users can't sign up for an app while they connect it to Claude.

Of these five goals, only the SSO requirement leads to a setting that can be changed, and that setting belongs to the other app.